`SENTRY_MCP_URL` in `src/fixer.ts` of the Sentry autofix quickstart (anthropics/claude-quickstarts) holds the address of the Sentry MCP server, and `src/sentry-login.ts` imports it. It has to be the same string as two other values: `mcp_servers[].url` in `agent.yaml` and the URL that `agents/setup.sh` greps for. The quickstart's CLAUDE.md gives the reason, which is that the Managed Agents platform matches credentials to MCP servers by URL. The setup script checks the vault for a credential for `https://mcp.sentry.dev/mcp`.